leadership-change-sourcing is a skill in the Lusha Talent Sourcing plugin, which is listed in the Claude marketplace on claude.com. Its job, as the listing puts it, is to "Find people whose position changed because a senior leader above them left or was replaced." The skill is meant for cases where the user asks who is in play after a leadership change or asks about executive departures.